**Our sync marks content "still exists" unless the Compliance API Activity Feed shows a delete event. A reviewer called that unsound. Why?**

The reviewer is right, because some deletions leave no matching event. A file that disappears together with its chat gets no `claude_file_deleted` activity; the chat's `claude_chat_deleted` activity is the one to look for. A chat removed by your organization's retention policy gets no `claude_chat_deleted` activity at all.

Your rule would report both as present while reads of their IDs return 404 `not_found_error`. A delete event is evidence that content was removed, but its absence proves nothing about whether the content survives.